**Getting a competitive analysis brief from Claude Cowork**

Suppose a product manager wants an analysis of a single rival, of several rivals at once, or of one feature area. In Claude Cowork, all three requests are covered by the same skill, which produces a competitive analysis brief for whichever scope is given. That skill is `/competitive-brief`, and it comes with the Product Management plugin.